The backend of a travel-itinerary builder calls Claude from three places: a booking handler, a nightly batch of updates, and a retry worker. A code review shows that only the booking handler attaches the approved profile's identifier.

The product uses the whole-application path of Enterprise Frontier Safeguards (EFS) on Claude Platform, where one user profile covers the application because the team answered No about end users and holds the key and bucket. On this path the profile ID goes on every request, so all three callers need it. The ID travels in this header, with the placeholder replaced by the real value:

```
anthropic-user-profile-id: <your user profile ID>
```

Routing matters as well: the requests go through the workspace that has EFS on. The team fixes the nightly job and the retry worker on both counts.